**Q: I'm writing the HTTP layer for an MCP client. How many endpoints do I call, and can I assume the reply is always plain JSON?**

You call one endpoint, and you can't assume plain JSON. In the Streamable HTTP transport of the Model Context Protocol (MCP), revision 2026-07-28, every message goes out as an HTTP POST to a single MCP endpoint. The reply comes back in one of two forms: a JSON object, or an SSE (server-sent events) stream. That stream is request-scoped, so it belongs to the particular request that produced it. A client that parses only JSON bodies would miss the streamed form, so write your reply handling to cover both.